**Q: What's an ARD, and what goes in it?**

ARD stands for Agent Requirement Document. In the agent playbook from Anthropic's forward deployed engineering (FDE) team, it is the output of the discovery sessions held with business subject matter experts and engineers, and it is similar to a product requirement document. It has seven parts:

- Business problem and impact
- Current-state workflow
- Proposed agent scope
- Guardrails and human review
- Evaluation and success criteria
- Security and governance
- Roles, risks, and timeline

The document is written during Step 02, Discover the use case, which opens Phase 2 of the playbook.